**Q: I want to pull per-user Claude Code commits and costs into our internal dashboard. We're on Claude Enterprise. That's the Admin API, right?**

You want the Claude Enterprise Analytics API for that. It returns per-user engagement along with Claude Code metrics, namely commits, pull requests and lines of code, and it has usage and cost endpoints as well. That covers both halves of your dashboard.

The Admin API serves a different purpose: it covers programmatic organization management. Choose the Claude Enterprise Analytics API when the job is reporting on usage, cost or Claude Code activity, and the Admin API when the job is managing the organization from code.